**Q: One of my households has a private fund showing a huge gain just months after we funded it, and it's carrying the whole household's return. Would the Claude for Financial Advisors review catch that?**

The data-sanity gate in the plugin's `portfolio-rebalance-review` skill has checks aimed at this. Magnitude flags a gain that looks implausible for the asset type and time held, such as a private fund up several multiples within months of funding, and Claude is told to confirm the mark with you before using it. Aggregation flags a sleeve or household return materially inconsistent with the sum of its parts; one position driving the whole return while everything else is flat or negative is "a signal, not a fact." Temporal flags any position whose valuation date precedes its first funding or contribution transaction.